The pair `@JsonProperty` and `@JsonIgnore` works in opposite directions on a tool class, a Java class that the Anthropic Java SDK turns into a tool when it is passed to `addTool(...)` on the beta `MessageCreateParams` builder. `@JsonProperty` includes a field or getter method that is not `public` in the JSON schema generated for the tool's parameters. `@JsonIgnore` excludes a field or getter method that is `public`. In this class, `location` appears in the schema and `callCount` does not.

```java
static class GetWeather {

    @JsonProperty
    private String location;

    @JsonIgnore
    public int callCount;
}
```